**No guessing tolerances from a STEP model**

Neither a model's nominal geometry nor typical practice may supply a tolerance when a customer sends only a STEP file to the `rfq-to-quote` skill of Claude for Manufacturing. The customer is asked instead, by way of intake, for the drawing or a tolerance spec, and the request sits on the `unreadables` list. Meanwhile each feature on the estimate has a null `tolerance` and shows:

```
reading_basis: unreadable_flagged
```

This handling is part of Path C1, which imports a STEP or other 3D file that arrives without a drawing.